Enterprise Data Controls is a Claude Platform offering with two options for Anthropic-managed storage, the arrangement in which Anthropic stores encrypted copies of a workspace's prompts and responses. An organization can use a customer-managed key, meaning a key it holds in its own key management service. It can also turn off Anthropic Human Review. Access comes from accepting the terms that also grant Enterprise Frontier Safeguards (EFS), a beta Zero Data Retention offering.